Tomorrow's calendar holds six customer calls, and an account executive has no notes, script or follow-up email ready. At Cox Communications, sellers in that position have SAMI, the sales side of the company's "ami" suite of marketing and sales agents. The Claude case study dated June 29, 2026 says SAMI runs on Claude through Amazon Bedrock like the other "ami" agents. It can help proactively identify high priority opportunities for a seller and then help pursue them. Where a seller once built a prep document, call script or customer email by hand, SAMI assembles it automatically. It brings together account history, product usage, prior call-center sentiment, propensity to buy, and a recommended micro-industry-specific script, alongside competitive intelligence pulled from public signals.